**I'd love a feel for "Analog Meditation", "Organic Systems" and "Geometric Silence" in Anthropic's canvas-design skill. How do they differ?**

These are three of the example design philosophies (aesthetic movements) in the canvas-design skill in anthropics/skills. "Analog Meditation" is quiet visual contemplation through texture and breathing room, with paper grain, ink bleeds, vast negative space and a Japanese photobook aesthetic. "Organic Systems" rests on natural clustering and modular growth patterns, using rounded forms and organic arrangements. "Geometric Silence" is pure order and restraint, built on grid-based precision and described as "Swiss formalism meets Brutalist material honesty." All three keep text sparse.